**After the IRAC part of the clinic memo is laid out, does the skill add anything else about how good the case looks?**

It does. In the legal-clinic plugin of Anthropic's claude-for-legal GitHub repository, the memo skill is run with this command:

```
/legal-clinic:memo
```

Step 3 of its workflow tells Claude to add a separate section after the IRAC blocks, which are the Issue, Rule, Application and Conclusion scaffolds built for each legal issue. That later section covers three things: the strengths apparent from the facts, the weaknesses apparent from the facts, and the open questions the memo cannot answer without more information. It stands apart from the per-issue blocks and comes after all of them.